**Who is counted in safety tables, and how: a textbook passage**

A clinical trial analyzes different groups of participants for different questions. The clinical-trial-protocol skill in Anthropic's anthropics/healthcare repository settles this in protocol Section 9.3, Populations for Analyses, which Step 4 (`04-protocol-operations.md`) sets at roughly 50 lines. Primary efficacy analyses use the Intent-to-Treat (ITT) population, or modified ITT if specified, and supportive efficacy analyses use the Per-Protocol population. Safety analyses use the Safety population. Modified ITT and Evaluable populations are defined only if applicable.

Anyone who received at least one dose of study intervention, even a partial dose, belongs to the Safety population and is analyzed under the treatment actually received. The optional Evaluable population serves a narrower purpose: it holds participants with valid baseline and post-baseline measurements for one endpoint and supports sensitivity analysis of that endpoint.

The Safety population is the denominator for adverse event (AE) tables. Events are coded with the MedDRA dictionary by System Organ Class and Preferred Term. Tables count participants with any AE, treatment-related AEs (a Possible, Probable or Definite relationship), Grade 3-4 AEs on the CTCAE severity scale, serious AEs, AEs leading to dose reduction, AEs leading to discontinuation, and fatal (Grade 5) AEs. Arms are compared descriptively without formal statistical testing, although a risk difference may be calculated if clinically relevant.

CTCAE grades reappear in the laboratory data. Shift tables move from the baseline grade to the worst post-baseline grade for hemoglobin, absolute neutrophil count (ANC), platelets, creatinine, ALT, AST and bilirubin. Each parameter also needs a threshold for Potentially Clinically Significant (PCS) values. The skill's examples are hemoglobin <8 g/dL, ANC <1.0 × 10^9/L and ALT >3× the upper limit of normal (ULN).